# Troubleshooting: MCP tunnel screens in claude.ai for Claude Enterprise Owners

An Owner (Owner or Primary Owner) manages MCP tunnels under **Organization settings > Tunnels** in claude.ai. These entries cover problems that appear on those screens.

**Symptom: the Tunnels page is missing, or its link opens another settings page.**
Confirm that you are an Owner in an organization on the Enterprise plan, and that no compliance configuration rules out tunnels. If both hold, ask your Anthropic account team for access to MCP tunnels.

**Symptom: the Tunnels page lets you only archive and revoke.**
This state is expected when the organization has lost the use of tunnels.

**Symptom: a tunnel's page has no Connect tokens section.**
The tunnel dates from the research preview. Follow the procedure for upgrading from research preview.

**Symptom: "Creating tunnel tokens is turned off for this organization".**
Both kinds of tunnel token, connect tokens and setup tokens, follow the organization's setting for allowing new API keys. Ask your Anthropic account team how to allow new API keys. Tokens that already exist keep working until they expire, so make the request before a connect token reaches its expiry.

**Symptom: the Token endpoint field rejects the URL.**
This field belongs to the Tunnel OAuth configuration, which holds the issuer and endpoints that Claude uses for sign-in. Enter a URL under `tunnel.anthropic.com`, or a URL on the same origin as **Authorization endpoint**. Any other address is refused. For example, a token URL on a second company hostname fails if that hostname differs from the origin of the authorization endpoint, while the tunnel hostname of a route to the authorization server fits the first rule.